**Q: Raw recording started OK in my Zoom Linux bot. How do I get the audio?**

Subscribe through the raw audio helper. After `StartRawRecording()` succeeds, the "Transcription Bot (Linux)" guide in the partner-built Zoom plugin for Claude calls `GetAudioRawdataHelper()`, confirms that the helper is not null, and subscribes a delegate:

```cpp
auto* audio_helper = GetAudioRawdataHelper();
if (!audio_helper) {
    std::cerr << "[ERROR] Failed to get audio helper" << std::endl;
    return;
}

SDKError audio_err = audio_helper->subscribe(new TranscriptionAudioDelegate());
if (audio_err != SDKERR_SUCCESS) {
    std::cerr << "[ERROR] Audio subscribe failed: " << audio_err << std::endl;
}
```

`TranscriptionAudioDelegate` is the guide's own class, derived from `IZoomSDKAudioRawDataDelegate`, which receives the raw meeting audio and sends it on to the transcription service. A null helper stops the routine early, and a failed `subscribe` call is logged with its error code.